**Update Bundle Repositories needs both lists for a move**

With Update Bundle Repositories, a repository changes sides between a Claude Tag Bundle's write access list (`repositories`) and read-only list (`read_only_repositories`) only when one request carries both lists. The reason is a rule for single-list requests: an added entry, meaning one that a current read doesn't return in that list, can't cover a repository that the Bundle holds in the other list. Only Claude Enterprise organizations can use the Claude Tag API, which is in beta.